An academic department head is deciding whether an automated research briefing would cover what a new investigator needs, so he asks what headings it contains. The clinical-trial-protocol skill in Anthropic's anthropics/healthcare GitHub repository defines a template for the research summary written at the end of Research Only mode. It opens with an overview of the device or drug:

```markdown
# Clinical Research Summary: [Intervention Name]

## Intervention Overview
- **Type:** [Device/Drug]
- **Indication:** [Target condition/disease]
- **Description:** [Brief intervention description]
- **Mechanism of Action:** [How it works]
```

Six more headings follow: Similar Clinical Trials, FDA Regulatory Pathway, FDA Guidance Documents, Study Design Recommendations, Key Insights and Recommendations, and Next Steps. The guidance part lists relevant FDA documents with links and key excerpts, and Next Steps applies if the user wants to proceed with full protocol development.